**Some of our engineers signed up for Claude with their work email ages ago, before we bought Enterprise. How long do they have to sort out those accounts once we take over the domain, and when does the clock start?**

They get 30 days. When a Claude Enterprise organization claims its domain, meaning it routes everyone signing in with that domain's address into the organization, anyone who already has a personal Claude account on the domain receives a 30-day migration window. The count begins at the moment you initiate the claim. Verifying the domain is a separate, earlier step that only proves ownership. Since initiating the claim starts the deadline, warn those engineers beforehand.